Two levels of access apply when a real estate investor uses BiggerPockets features in Claude. Any member can search the library of blog articles and forum discussions, but running a deal calculator takes BiggerPockets Pro or a free Pro trial that is still active. In both cases the connection is made the same way: the user signs in to the BiggerPockets plugin from the Claude marketplace with their BiggerPockets account.